Amara's timeline view puts a green tick beside a step whenever an agent's background job leaves it. A job that timed out halfway through a step still got the tick, which misled her editors.

In Claude Managed Agents (beta), the event she was using is `workflow_run.phase_ended`. It belongs to a workflow run, the background work that a session's agent starts, and it is emitted either when the run's plan leaves a phase or when the run's end closes the phase. It does not say whether the plan finished the phase's work or why it left, so "closed" is the accurate label.

The event is still good for timing. One is emitted for every `workflow_run.phase_started`, its `phase_started_id` points to the event that opened the phase, and it comes before the run's `workflow_run.status_ended`. List Events (`GET /v1/sessions/{session_id}/events`) returns all three types.